**The provider serves fast mode, but the server won't accept it**

If your self-hosted Claude Managed Agents server runs on `bedrock`, or on a gateway whose format isn't `anthropic-messages`, it starts with fast mode switched off even for models the provider can run fast. After confirming that the provider does serve fast mode for a given model, set `fast_supported` to `true` in that model's entry. This fix doesn't carry over everywhere: fast mode is not available with `vertex`, and applying the flag to standard `claude-opus-5-5` on `foundry` causes all turns of fast-requesting agents to fail.